Can one key encrypt both your storage bucket and your Claude Platform data? It shouldn't. A workspace that pairs customer-owned storage with your own data encryption key needs two separate keys. The first comes into being alongside the bucket and its roles, encrypts the bucket, and is called the bucket's key. The second, made in your key management service and attached to the workspace to encrypt your data, is the customer-managed key (CMEK).